**Our leadership assumes the quickest payback from AI in retail comes from flashy customer-facing features. Does Anthropic's retail guide back that up?**

No. Anthropic's Enterprise AI Transformation Guide for Retail acknowledges that consumer-facing AI experiences capture headlines, but it says the fastest return on investment often comes from operational workflows. The examples it gives are demand forecasting, vendor management, compliance documentation and inventory optimization. The guide calls these back-office uses "unglamorous" and argues that they deliver measurable savings without customer-facing risk. It adds that they build organizational capability and executive support before a retailer expands to higher-visibility applications. The wording is "often", so the guide presents this as a common pattern rather than a rule for every retailer.